**WebFetch's error for a refused host**

WebFetch, Claude Code's tool for fetching web pages, returns an error when the domain safety check refuses a host. Claude Code 2.1.359 (January 5, 2027) improved the wording of that error so that it states two things. It says that Claude Code itself blocks the host, and it says that the site was not contacted. The message therefore attributes the refusal to Claude Code and not to the website.